**Getting new Claude Code sessions to open on the model I want**

*Every morning I start Claude Code and pick my model with `/model` before doing anything else. Is there an environment variable for the starting model?*

There is: `ANTHROPIC_DEFAULT_MODEL` sets the model that new sessions start on by default. It requires Claude Code v2.1.236 or later, so confirm your version before relying on it. To apply it whenever `claude` runs, add it under the `env` key in `~/.claude/settings.json`:

```json
{
  "env": {
    "ANTHROPIC_DEFAULT_MODEL": "<model>"
  }
}
```

Watch out for the similarly named variables. `ANTHROPIC_DEFAULT_OPUS_MODEL`, `ANTHROPIC_DEFAULT_SONNET_MODEL` and `ANTHROPIC_DEFAULT_HAIKU_MODEL` set the model IDs that the `opus`, `sonnet` and `haiku` aliases resolve to, which is a different job from choosing the starting model.